**We aren't on Claude Enterprise, but I assumed any organization with an API key could script RBAC group cleanup. Can we?**

No. The RBAC Groups API of the Claude API is available to Claude Enterprise organizations only, and holding an API key doesn't change that. The restriction covers the Delete RBAC Group endpoint, `DELETE /v1/organizations/rbac_groups/{rbac_group_id}`, which removes a role-based access control group and is listed in the beta section of the API reference.

So confirm that your organization is a Claude Enterprise one before writing the script. Even on Claude Enterprise, expect one exception: groups provisioned by an identity provider (source type `"scim"`) can't be deleted via the API while a directory is connected.